**Questions from developers embedding srt on Windows**

The Anthropic Sandbox Runtime (srt) can be used as a library as well as a CLI tool. These questions concern programs that ship it on Windows.

*My application is one multicall binary that includes `srt-win`'s CLI. How does srt find it?*
Set `windows.srtWin.path`, the path to the `srt-win` binary. Spawns then pass `--srt-win` as `argv[1]`, so your dispatcher can route the call to `srt_win::run_from_args`. If the setting is omitted, srt resolves the packaged `vendor/srt-win/<arch>/srt-win.exe`.

*Can I bundle the MXC SDK for the experimental `'mxc'` backend?*
Yes. Hand it to `initialize()` as the `windowsMxcSdk` option, an object carrying the SDK's `probe()` and `spawn()`, and the package is not resolved. Otherwise you install `@microsoft/mxc-sdk` yourself, because it is an optional peer dependency. It requires Node 24 or later.

*Will the MXC backend run on Bun?*
Bun needs a build whose `fs` streams accept `windowsHandle`. Node 24 works.

*Do I have to call `windowsTrustCa()` before enabling `network.tlsTerminate`?*
No. That function and `srt-win user trust-ca` still exist, but `initialize()` has stopped checking for them. The man-in-the-middle certificate authority (MITM CA) need not be in the sandbox user's certificate store, since only Schannel clients read that store and they do not run inside the sandbox.

*When should I set `windows.sublayerGuid`?*
Only when enterprise tooling installed the filters under a custom sublayer. The value is the GUID of the Windows Filtering Platform (WFP) sublayer under which the filters were installed. In every other case, omit it and the compile-time default is used.